**Moving from Messages API requests to an agent definition**

A team porting a workflow from Claude Messages API calls into an agent definition may try to carry over its `thinking` setting and find no place for it. Nothing is missing: the definition simply does not include such a field. Claude's reasoning before answers stays enabled at all times there, and the configuration is chosen by the product, not by the developer. That always-on arrangement is how thinking works in Managed Agents.